**`claude plugin validate`**

`claude plugin validate` is a Claude Code shell command that marketplace operators run against a marketplace directory to check a plugin's `relevance` block, the object that defines when the plugin is suggested to users, before publishing.

```bash
claude plugin validate ./my-marketplace
```

Every finding is printed with the path of the field it's about. The output closes with one of three results: `Validation passed`, `Validation passed with warnings`, or `Validation failed`.